Up to 24 hours since last use is how long Claude Platform caches a JSON schema sent to constrain a response. Nothing else is cached, and the prompts and Claude's outputs are not stored. Tools marked `strict: true` (strict tool use) run through the same grammar pipeline, so these terms include them. With restrictions for Covered Models, this is the qualified Zero Data Retention (ZDR) eligibility of structured outputs.